Lena, who looks after automation for a regional newspaper, wants to see which Claude Managed Agents deployments are on hold. Separately, her editor wants a list that also shows deployments the team has retired to the archive.

In the Anthropic Terraform provider (public beta), the `anthropic_beta_deployments` data source handles these as two different requests. The `status` argument filters by `active` or `paused`, and leaving it out returns both. Archived deployments are controlled by `include_archived`, a Boolean that includes them when true and defaults to false, which excludes them. The two arguments cannot be combined, so Lena writes two blocks:

```hcl
data "anthropic_beta_deployments" "paused" {
  status = "paused"
}

data "anthropic_beta_deployments" "with_archived" {
  include_archived = true
}
```

The first block gives her the paused deployments, and the second gives the editor the list with archived ones included.